**We'd like Claude to answer questions about our GitHub code from Slack, but we don't want it pushing anything or leaving comments. Is there a middle ground?**

There is. Claude Tag, which lets you use Claude in Slack, gained a read-only level for repositories in the Claude Code 2.1.341 release of December 9, 2026. The level is found in admin settings and applies to github.com repositories. With a repository at that level, Claude can read it from Slack but can't push to it or comment. A later release moved Claude Tag in Slack from beta to generally available on Team and Enterprise plans.